**Q: I work in SaaS. Food banks all do roughly the same thing, so surely rolling FreshTrak out to a new one was just a matter of creating another account?**

It was much harder than that, according to Anthropic's case study on Mid-Ohio Food Collective, which makes FreshTrak. Every food bank is its own organization, and every state has its own regulations for federal food programs like TEFAP and CSFP. Each deployment therefore meant adapting the software by hand. Taking the platform to other food banks at scale was the largest of the team's unbuilt ideas. Nick Davis, Chief Innovation Officer, cited an adage from the field, "if you've seen one food bank, you've seen one food bank," and said, "Until AI, that made it extremely difficult to scale to the next state or the next location."